# Worked example: dating an Anthropic TypeScript SDK install from four clues

An engineer inherits a 2023 project built on anthropic-sdk-typescript, the TypeScript client for the Claude API. The vendored copy of the SDK has lost its version label, so she works out a lower bound from what it contains.

**Clue 1: dependencies.** The SDK copy does not list `qs` among its dependencies. Version 0.5.7, released on 2023-07-19, dropped `qs` because it was not needed. The absence fits 0.5.7 or later.

**Clue 2: aborted signals.** A signal is an object passed with a request so that the caller can abort it. One of the project's tests aborts a signal first, passes it to a streaming request, and expects an error straight away. The test passes. That behavior was introduced in 0.5.8 on 2023-07-22, which made streaming requests throw immediately when given a signal that was already aborted. The estimate rises to 0.5.8.

**Clue 3: the raw response.** A logging module uses the client's support for accessing the raw response object. The client gained that ability in 0.6.0, released on 2023-08-12, so the estimate rises again.

**Clue 4: browser detection.** The client code checks whether it is being used in a browser. Detection of browser usage was also a 0.6.0 feature, which agrees with clue 3. It should not be confused with support for browser usage, which was added in 0.27.0 on 2024-08-21.

**Result.** The four clues point to 0.5.7, 0.5.8, 0.6.0 and 0.6.0. The highest one decides, so the copy is 0.6.0 or newer and was released no earlier than 2023-08-12. None of the clues sets an upper bound.